In the **Security posture** row of a custom role's **Admin permissions** tab, **Can view** grants read-only access to claude.ai's Security posture page. The member sees the page and can do nothing more: attesting, clearing an attestation, and turning the page off and on are all unavailable. Reading is not reduced, however, since the member sees every comment that the page displays to an Owner. The setting takes effect only for members whose role type is **Custom**.